**No per-entry-point code for connector sign-up**

A developer supporting the beta of signing in with Claude doesn't need one handler for people who add a connector from the Connectors Directory and another for those who add it from a chat suggestion. A single implementation on the authorization server is enough wherever the **Continue with Claude** dialog box appears. This works because Claude's request, which asks for access to the person's account with the developer, is identical from each of those places.